A video-game publisher's platform engineer wants a year-over-year report on how the organization's activity with Claude has changed. Her workaround so far is to copy records into her own archive every week, on the assumption that Anthropic discards them quickly.

The Activity Feed, part of Anthropic's Compliance API, retains data for 6 years, which is a long enough window for comparing one year with the next.

Her assumption came from reading about legacy zero data retention (Legacy ZDR) and HIPAA readiness, two of Anthropic's data handling arrangements for the Claude API. Data accessible through the Compliance API sits outside those arrangements and follows its own retention model. The 6-year figure for the Activity Feed shouldn't be applied to everything the Compliance API exposes: chat, file, and project content from claude.ai follows the organization's retention policy instead, unless a user deletes it sooner.